A community theatre's stage-management tool shows the agent's notes for the current run. Its home-made filter keeps any path beginning with `/notes`, so retired files from `/notes-archive/` keep appearing on screen.

The list call for memory stores handles this properly. A memory store is a beta Claude Managed Agents feature holding text documents, called memories, that persist across sessions and are addressed by path. Its `path_prefix` parameter scopes a listing to one directory. The value must end with `/`, and it matches whole path segments instead of raw characters. So `path_prefix=/notes/` returns `/notes/todo.md` but leaves out `/notes-archive/todo.md`. With the Python SDK:

```python
page = client.beta.memory_stores.memories.list(
    store.id,
    path_prefix="/notes/",
)
for item in page.data:
    print(item.type, item.path)
```

With `depth` omitted, as here, the list covers the whole subtree under `/notes/`.